Right after a deploy, every request from a hotel's guest-messaging bot starts failing. The only change Marek Boateng made was retyping one header by hand to try an experimental Claude feature, and he dropped a letter:

```http
anthropic-beta: context-managment-2025-06-27
```

The `anthropic-beta` header tells the Claude API which beta features to enable. When it holds an invalid beta name, the API answers with HTTP status `400`, and the error's type is `invalid_request_error`. A typo therefore costs the whole request, which explains why the bot went quiet.

The fix is to restore the documented name of the context editing beta:

```http
anthropic-beta: context-management-2025-06-27
```

If the bot doesn't need the beta, Marek can instead try again without the header, which is the other route the error message suggests.